Render jobs at an animation studio are queued through a tool server on the office network, with no public address. A developer wants a Claude agent to check and requeue failed frames, and first tries pointing the hosted connector at the server's internal hostname.

That route fails by design. The server speaks Model Context Protocol (MCP), and the MCP connector in Claude Managed Agents (beta) opens its connection from Anthropic's side. It works only when the server exposes an HTTP endpoint Anthropic can reach, either directly or through an MCP tunnel.

The studio can avoid both. A self-hosted sandbox worker, the process the studio runs inside its own sandbox, can be the MCP client itself. The developer declares the render server's tools on the agent as custom tools, meaning tools the studio's own code runs, and the worker carries each call to the server.